When a consulting firm winds down its partner liaison team, the admin, Leo, switches off "Share resources with this group" in his Claude Enterprise organization. The next day, team members still open projects shared with the group earlier.

That setting blocks new shares only; it doesn't revoke existing ones. To revoke them, Leo opens the group's edit form, selects "Remove this group's access to all [number] projects" under Visibility settings, where the number is the group's project count, and saves the group.

The removal has the opposite limit: it revokes existing shares without blocking future sharing. An admin who wants both effects does both, so Leo keeps the sharing setting off as well. Removal runs in the background, and for groups with more than 1000 shared projects it can take several minutes or longer.